**Q: Auto-review was always on for me in the Claude Science app, so it should still be checking my analyses in Claude, yes?**

No. Auto-review, which has the Reviewer check Claude's work automatically, starts off in Claude regardless of how you set it in the standalone app, and you have to turn it on. On Team and Enterprise, your admin must allow it before you can.

Once enabled, it uses up your usage faster, and it runs after Claude finishes an analysis, never midway through one. Should it fail to run in a chat you added from the app, start a new chat. Leaving it off still lets you run the Reviewer on demand.